**Questions and answers: what Claude Tag considers before replying in Slack**

**What information does Claude Tag use to decide whether to respond?**
Since an update that Anthropic announced on August 13, 2026, it draws on three things: context from across the entire Slack channel, its own memory, and the standing instructions that the user has given it.

**How did it decide previously?**
Earlier, Claude Tag took Slack messages one at a time and judged each on its own. The update replaced that message-by-message approach with one in which the whole channel is read before Claude Tag chooses to jump in.

**What was the release status, and which accounts were covered?**
The Claude changelog marked the update as beta. It listed Team and Enterprise as the account types and Slack as the surface.

**Does the additional context use up a plan's allowance?**
As of the August 13, 2026 announcement, it did not. Anthropic said the extra context was not being counted toward usage limits or toward spend limits, and that this held on any plan.

**Is that exemption permanent?**
Anthropic did not describe it as permanent. It said the extra context "doesn't currently count" toward those limits, which reports the situation on the date of the announcement. A team reading this later should treat it as a statement about August 13, 2026.